**Turning a typical closing screenshot into a standing request**

Claude models that use `computer_toolset_20260801`, such as Claude Sonnet 5.5, often send several desktop actions in a single turn and usually, though not always, finish with a capture of the screen. To request that final capture each time, state the wish in the system prompt. A suitable sentence is `End each group of actions with a screenshot so you can verify the result before continuing.` The multi-call turns that this sentence targets are called batch actions in the Claude API computer use tool.